**Q: Okay, I've got a summary of my agent's conversation back from Claude. Since the model wrote it, I append it to the history as an assistant turn, right?**

The sample compaction function in the Claude Cookbook (published March 20, 2026) does neither of those things. It discards the old messages and returns a new list holding a single user message, labeled `[conversation summary]`. In Python, with `resp` as the response from the summarizing `client.messages.create` call:

```python
summary = resp.content[0].text
return [{"role": "user", "content": f"[conversation summary]\n{summary}"}]
```

That one-item list becomes the agent's whole history, and the agent continues from it. This shape belongs to the hand-built approach. The Claude API's native compaction, the `compact_20260112` context edit (beta `compact-2026-01-12`), uses a typed `compaction` content block instead.